After banning Inter from his instructions, a startup founder worries that Claude will simply settle on one new favorite font for every prototype. Anthropic's authors described this risk on November 12, 2025 in "Improving frontend design through Skills": even with explicit instructions to avoid certain patterns, the model can default to other common choices, such as Space Grotesk for typography. They called it converging to a different local maximum. Their `<frontend_aesthetics>` prompt therefore ends with this guidance:

```
Interpret creatively and make unexpected choices that feel genuinely designed for the context. Vary between light and dark themes, different fonts, different aesthetics. You still tend to converge on common choices (Space Grotesk, for example) across generations. Avoid this: it is critical that you think outside the box!
```

The authors said the final reminder to "think outside the box" reinforces creative variation. The founder can close his own prompt the same way.